A florist's order app writes greeting-card messages with Claude. Its developer is moving it to Claude in Amazon Bedrock and has swapped the client, but the configuration file still holds the model name from the old setup. She wonders whether that string can stay.

It needs checking. Model IDs for Claude in Amazon Bedrock, which are used with the `AnthropicBedrockMantle` client, start with the prefix `anthropic.`. A configured ID without that prefix does not have the form this route uses.

She opens `https://platform.claude.com/docs/en/build-with-claude/claude-in-amazon-bedrock.md` and copies the exact ID for her model. The page also shows `AnthropicBedrockMantle` in each SDK language and gives the auth paths, the available features and the regions. She confirms there that her region is listed and that the features the card writer depends on are available. The similarly named `AnthropicBedrock` client serves a separate route, `bedrock-runtime`.